**Review my checklist for unmarking a ZDR end customer?**

*It's one line so far: "set the attestation to null on the Claude API user profile." A teammate says it's missing something.*

It's missing the first step. Removing the eligibility mark doesn't stop zero data retention (ZDR) for that end customer's requests. The checklist needs two items, in this order:

1. Stop sending that end customer's requests with ZDR.
2. Update their user profile with `POST /v1/user_profiles/{id}`, setting `efs_edc_20261119` to `null` in `policy_attestations`.

The update uses the beta that set the mark, `platform-efs-attestation-2026-11-05`. Add one check ahead of the second item: if the end customer also has Enterprise Frontier Safeguards through you, ending their ZDR doesn't call for removing the mark, so leave it on the profile.